**Q: Since sending goes through the chat client in the Zoom Video SDK for Web, I assume I listen for incoming messages on the chat client too. Right?**

That assumption is mistaken. In the Zoom plugin for Claude's chat guide, the listener for `chat-on-message` is registered on the main `client`:

```javascript
client.on('chat-on-message', (payload) => {
  const { id, message, sender, receiver, timestamp, isPrivate } = payload;
  console.log(`[${sender.name}]: ${message}`);
});
```

The payload has six fields. `id` is the message ID and `message` is the text. `sender` has the shape `{ userId, name, avatar }`, while `receiver` is either `{ userId, name }` or `'everyone'`. `timestamp` is a Unix timestamp, and `isPrivate` is a boolean that tells you whether the message was private.